`FileParam` or string: those are the two types that the `file:` argument of `$client->files->upload()` accepts in the Anthropic PHP SDK, version 0.43.0 or later, when uploading to the Claude Files API. A resource returned by `fopen()` is neither, and passing one unwrapped raises a `TypeError`. Wrapping the handle with `FileParam::fromResource()` turns it into an accepted value.

```php
use Anthropic\Core\FileParam;

$handle = fopen('upload_me.txt', 'r');

// TypeError: $client->files->upload(file: $handle);
$file = $client->files->upload(
    file: FileParam::fromResource($handle, contentType: 'text/plain'),
);
```